A retired electrical engineer has found the repository that appeared on her laptop during setup, and she wants to know which folder holds the code running on her handheld.

For the M5Stack Cardputer-Adv set up through the cwc-makers plugin, that folder is `buddy/` inside the local `build-with-claude` clone. The plugin's `/maker-setup` command clones `moremas/build-with-claude` as its first step. The `buddy/` directory is the MicroPython payload that the m5-onboard skill, the plugin's provisioning playbook, installs onto the device's `/flash/`. The cardputer-buddy skill, which handles app work after provisioning, tells Claude to work inside that clone. Paths in the skill such as `buddy/device/apps/` for app files and `buddy/scripts/` for the dev loop tools refer to that clone, so her edits belong there too.